The `/cim [company]` command belongs to the Investment Banking Plugin in Anthropic's anthropics/financial-services repository. It drafts a Confidential Information Memorandum, abbreviated CIM:

```
/cim Target
```

What comes back is a full CIM document containing an executive summary, a business overview, financial analysis, and market positioning. The repository describes its outputs as drafts of analyst work product for review by a qualified professional.